`idle` is a status of a Claude Managed Agents session, and by itself it doesn't tell a client that the turn is over. The deciding information is the `stop_reason` on the latest idle event, `session.status_idle`. A client keeps consuming the stream when `stop_reason.type` is `requires_action` and leaves its loop for any other type.